Someone who would rather be guided through prerequisites, provisioning and a first conversation than follow manual steps can hand the job to Claude Code, which works from the project's CLAUDE.md file. Running `claude "walk me through setting up this demo"` inside the `managed-agents/copilot-kit-ag-ui` directory starts that walkthrough, and the README of the Claude Managed Agents × CopilotKit finance assistant quickstart names it as the quickest way to get running.